How long does a family historian wait before the first word shows up? The developer of a genealogy app on Claude Managed Agents wants to measure that, along with total reply time, but is unsure which stream events bracket each interval.

With live previews enabled (incremental text, requested through `event_deltas[]` on the stream connection), a turn that completes normally always follows one order:

```
session.status_running
span.model_request_start
event_start
event_delta            (zero or more)
agent.message          (buffered, complete text)
span.model_request_end
```

The wait for the first word can be timed from `span.model_request_start` to the first `event_delta`. The timer has to tolerate having no delta at all, since zero is allowed. The full text arrives in the buffered `agent.message`, just before `span.model_request_end`.

This order holds only for normal turns. After an error or interruption the buffered message may never arrive, although `span.model_request_end` still does.